Extra `cache_control` markers cannot repair a Claude API prompt that is ordered badly. A marker only sets a breakpoint, and the cache key for that breakpoint depends on every byte rendered before it. If volatile content comes early, each later breakpoint is invalidated however many there are. With stable content placed ahead of volatile content, most prompt caching works for free.